**Review notes: reading a whole branch in Claude Code's diff panel**

A teammate used the diff panel (opened with `/diff` in fullscreen rendering, Claude Code v2.1.287 or later, in a git repository and a terminal at least 110 columns wide) to check a branch and wrote, "Four files changed, nothing else touched." These comments explain why that count may be incomplete.

**Comment 1: check the comparison base.** The panel can compare against three things. Press `Ctrl+X B` to cycle from this session's changes, to uncommitted changes as one list, to everything since the branch split from the default branch. For a branch review, the third is the one you want. Claude Code remembers the choice for each repository, and you can rebind the key.

**Comment 2: expand the hidden files.** The list leaves out test files and generated files, and it folds changes made before this session into a single line at the bottom. Clicking either count line expands it.

**Comment 3: scroll the list, not just the panel.** The mouse wheel scrolls the panel. A file list too long to fit has its own keys: `Alt+Up` and `Alt+Down`, or `Ctrl+Up` and `Ctrl+Down`. Clicking a row jumps to that file.

**Comment 4: the submodule won't show file edits.** You mentioned changing files under the `vendor/lib` submodule. In the changes `/diff` reads from git, edits inside a submodule don't appear. The submodule shows as a single entry, and only when the commit it points to changes.